**Legacy ZDR: whom to ask**

Legacy ZDR (legacy zero data retention) is arranged through different contacts on different platforms:

- **Claude API:** the Anthropic sales team, at claude.com/contact-sales.
- **Claude Platform on AWS:** the customer's Anthropic account representative.
- **Claude Models on Google Cloud (Anthropic managed):** the customer's Anthropic account representative.
- **Claude in Microsoft Foundry:** the dedicated guidance titled Legacy ZDR on Claude in Microsoft Foundry, which also explains where ZDR is enabled.